Devika is writing her doctoral thesis in history and suspects that she spends more of her Claude sessions on side questions than on her chapters. She also has a hunch that she does most of this work late in the evening, and she would like something better than a hunch.

Claude's monthly recap, named Reflect, covers three things that bear on her question. The first is which topics took the user's time. The second is the day and the hour when the user was most active. The third is a few observations about the way the user works with Claude.

The topics let Devika compare thesis work with detours, and the most active hour tests her guess about evenings. Reflect was announced in beta on July 9, 2026, requires memory to be on, and appears under Settings > Wellbeing > Reflect.